**Q: I started working in the terminal with Claude Code but would rather finish in the desktop app. Do I have to start over and re-explain everything?**

No. Type `/desktop` and the current session continues in the Claude Code Desktop app. The alias `/app` does the same thing if you want fewer keystrokes. The handoff isn't available in every setup, though: `/desktop` has requirements that cover which platforms are supported, which sign-ins work, and the minimum versions for them. If the command doesn't work for you, compare your platform, sign-in method, and version against those requirements.